Mentioning the word `ultracode` in a Claude Code prompt, for instance when searching files for it, would normally opt in to a dynamic workflow (a multi-subagent script that Claude writes). For a one-time mention, backticks around the word prevent that. Once the highlight has appeared in the terminal, it can be cleared with `Alt+W`, with `Option+W` on macOS when Option acts as Meta, or with Backspace pressed directly after the word. Anyone who never wants the word to start a workflow should open `/config` and switch off the setting named **Ultracode keyword trigger**.